During a hiring wave, Tomás, who handles onboarding at a veterinary clinic chain, hears that the cap on how many people can belong to the company's Claude organization was changed last month. He has been keeping the number in a spreadsheet and no longer trusts it.

Instead of asking around, he can have the Compliance API activity feed queried at `GET /v1/compliance/activities`. A change to the organization's members limit appears as a `members_limit` entry in the `updates` array of a `claude_organization_settings_updated` activity. Its `current_value` is the number immediately after the change, and its `previous_value` is the number immediately before it:

```json
{"type": "members_limit", "previous_value": 80, "current_value": 120}
```

Either field is optional and can be null, so a missing number should not be treated as zero. The surrounding activity also carries an `actor` field.